Mei, a game developer with a well-used local git checkout, runs `/teleport` in Claude Code and gets a message about her stash, the place where git sets uncommitted changes aside.

Claude Code's teleport has requirements for the checkout, and it can report stash problems in three wordings:

```
Nothing was stashed: this checkout has a MERGE_AUTOSTASH record
Nothing was stashed: refs/stash is set, but git lists no stash entries
the stash list holds something /teleport did not put there
```

The first points to a `MERGE_AUTOSTASH` record, the second to a mismatch between `refs/stash` and git's stash list, and the third to an entry that `/teleport` didn't create. Where the message begins with "Nothing was stashed", her changes were not set aside. `Branch '<branch>' was not checked out` is also a teleport requirements error. Mei should inspect the git state that her message names before retrying.